The Owner of a design agency's Claude Team account flipped one setting so that staff could get skills from connected servers. The next morning, staff who sign in with /login report that nothing has changed.

One switch is not enough. Skills over MCP, the beta feature that lets an MCP server deliver skills alongside its tools, stays off for Team and Enterprise members who sign in with /login until an Owner turns on two switches. The first is the Skills over MCP switch, found in admin settings under Connectors. The second is the existing Skills switch. The agency's Owner should open admin settings, check the Skills over MCP switch under Connectors, and then confirm that the Skills switch is on too. The feature remains off while either one is off.